Whether a host allows custom headers narrows the ways a Zoom Meeting SDK Web app can enable SharedArrayBuffer, the shared-memory web API that requires cross-origin isolation. With header control, Anthropic's knowledge-work-plugins Zoom plugin points to Cross-Origin Isolation headers for production, credentialless headers for production with third-party content, and Document-Isolation-Policy for Chrome/Edge 137+ with iframes. Without custom headers, two methods remain: service workers, suited to GitHub Pages and static hosts, and Chrome Origin Trials, meant for testing only. Of the five, Chrome Origin Trials alone is temporary.